How big must a gain be before it counts? A developer asks this about a trivia game whose prompt has Claude synthesize a corpus of background facts, which a fixed test set then queries for a score.

Because the scored corpus is generated from the prompt being tuned, the answer comes from measuring build variance. This check belongs before round 1 of a hillclimb, the loop of editing a Claude-powered app and rerunning a fixed eval:

1. Leave the prompt unchanged.
2. Rebuild the baseline corpus two or three times.
3. Score each build the same way.

The spread across those no-change rebuilds is the floor that the effect of one edit has to clear. A smaller gain could come from rebuilding alone. Rescoring a single build does not supply this number, since it captures only the noise of scoring a fixed corpus.